Checkpoint behavior, meaning where Claude Fable 5 stops for the user in a long-running workflow, can be set with a short instruction that doesn't enumerate every case:

```text
Pause for the user only when the work genuinely requires them: a destructive or irreversible action, a real scope change, or input that only they can provide. If you hit one of these, ask and end the turn, rather than ending on a promise.
```